**Q: We need to roll back the Claude Console organization limit in Claude Desktop. Is pulling the whole profile the quickest way?**

No. Removing the whole managed profile lifts nothing until the app restarts. Set `enforceConsoleSignInOrgList` to `false` or remove that key instead. It is the key that makes Claude Desktop 5.11492.0 or later refuse organizations missing from `forceLoginOrgUUID`.

For Claude Console sign-in, the app applies a change to either `enforceConsoleSignInOrgList` or `forceLoginOrgUUID` shortly after its next configuration re-check, and it needs no update and no restart. One side effect remains: a change to `forceLoginOrgUUID` still starts the `relaunchEnforcementHours` countdown.